Mei builds reports for a mobile game studio. Each event row stores its details as one nested bundle of named values, and she needs a single field out of it.

The SQL dialect reference in the data-context-extractor skill, part of the data plugin in Anthropic's knowledge-work-plugins repository, shows how each dialect reaches into JSON, variant and struct columns:

```sql
-- Snowflake (variants/JSON)
variant_col:field_name
-- Databricks (JSON), or GET_JSON_OBJECT()
json_col:field_name
-- MySQL
JSON_EXTRACT(col, '$.field')
col->>'$.field'
-- PostgreSQL/Redshift
json_col->>'field_name'
json_col->'field_name'
-- BigQuery and Databricks (structs)
struct_col.field_name
```

Snowflake and Databricks both offer colon notation. In PostgreSQL/Redshift the choice of operator decides the result: `->>` returns text and `->` returns JSON. If Mei's bundle is a struct in BigQuery or Databricks, she uses dot notation instead.